**`notify_when_idle` on Claude Code's `SendMessage`**

`notify_when_idle` was added to cross-session `SendMessage`, which Claude Code sessions use to message each other, in version 2.1.236 on August 19, 2026. It asks another Claude Code session on the same machine to send one notice the next time that session goes idle. The feature is opt-in and one-shot, and it involves no polling. The release listed it for macOS and Linux.